**Searching an uploaded archive from the shell**

Not every sandbox task needs Python. When Claude has to open a compressed set of log files and search them for a pattern, shell utilities can do the job: unzip, unrar or 7zip for the archive, then fd and rg (ripgrep) for locating files and text. The calculator bc and sqlite are there as well. Tools such as these are part of the container that the Claude API code execution tool provides, which has no internet access for downloading additional packages.